A finance manager receives a spreadsheet exported from TRES Finance by a teammate, with no note about which report it is. She wants to know whether anything in it looks wrong and what needs follow-up.

The `tres-report-analyzer` skill, part of the TRES Finance plugin for Claude Code, analyzes uploaded TRES Finance report exports in XLSX format. It identifies the report type from the sheet structure, so the teammate's missing note is not an obstacle. It then runs targeted checks via the script `scripts/analyze_report.py`. The result is a summary of anomalies and action items. The manager uploads the XLSX file and works from that summary to decide what to chase.